**Q: Minimum SDK and runtime versions for the Browser Toolset Quickstart in claude-quickstarts?**

The Browser Toolset Quickstart (anthropics/claude-quickstarts) needs Python 3.10+ or Node.js 20+, an Anthropic API key in `ANTHROPIC_API_KEY`, and an Anthropic SDK that includes the browser toolset helpers. In Python that is `anthropic` 2.0 or later, with the helpers in `anthropic.tools.browser`. In TypeScript it is `@anthropic-ai/sdk` 1.0 or later, with the helpers in `@anthropic-ai/sdk/helpers/beta/toolsets`. The quickstart's `requirements.txt` and `package.json` pin these versions, so the normal install picks them up:

```bash
cd browser-toolset/python
python -m venv .venv && source .venv/bin/activate
pip install -r requirements.txt
```

```bash
cd browser-toolset/typescript
npm install
```